`deny` is the answer to give a paused tool call in Claude Managed Agents when no person is watching the run. A call is paused when it waits for approval, as can happen under the `auto` permission policy. The opposite answer, `allow`, must never be sent to every paused call as a blanket rule, so an event loop should not be coded to approve whatever it is asked.